New corporate clients arrive at a bank's onboarding team every week. Daniel, who leads the team, has staff gathering paperwork on each company, reading through the original documents, and writing up unusual cases for the compliance team to look at.

Anthropic's KYC screener covers that sequence. KYC stands for know your customer, the onboarding checks run on new clients. KYC screener assembles entity files, reviews source documents, and packages escalations for compliance review. The cases it escalates are prepared for Daniel's compliance colleagues to examine.

It is one of five finance and operations templates among Anthropic's ten pre-built finance agent reference architectures. Each template packages the skills, tools, and data connections that a workflow needs, and the bank can customize it to its own data sources and review steps. Anthropic's guide for the financial industry says analysts review, iterate on, and approve an agent's outputs before anything moves downstream.